# Backend Meeting Work in the zoom-general Skill

The partner-built Zoom plugin in Anthropic's knowledge-work-plugins GitHub repository is a Claude plugin for planning, building and debugging Zoom integrations. One of its skills, `zoom-general`, serves as a cross-product reference. It contains a "Common Use Cases" table in which every row names a Zoom integration scenario, links to a use-case or reference file for it, and lists the plugin skills needed to build it.

Several rows describe backend work, and they differ in which skills they add to `zoom-rest-api`, the plugin's skill for Zoom's REST API.

Meeting Automation is the simplest. It means scheduling, updating and deleting meetings programmatically, and `zoom-rest-api` is the only skill it needs.

Two scenarios need three skills: `zoom-rest-api`, `zoom-oauth` and `zoom-webhooks`. The first creates a meeting, processes real-time updates and refreshes OAuth tokens safely in one design. The second is the High-Volume Meeting Platform, a design for distributed meeting creation and event processing with retries, queues and reconciliation.

Recordings need a pair of skills. Recording & Transcription, which downloads recordings and gets transcripts, uses `zoom-webhooks` plus `zoom-rest-api`. The Recording Download Pipeline, which auto-downloads recordings to your own storage such as S3 or GCS, uses the same two.

The Rivet Event-Driven API Orchestrator takes another route to combining events and API calls. It is a Node.js backend that joins webhooks and API actions through Rivet module clients. Its skills are `rivet-sdk`, `zoom-oauth` and `zoom-rest-api`; `zoom-webhooks` is not listed for it, although the backend handles webhooks.